# Which field answers which question: `anthropic_beta_vault` in Terraform

The `anthropic_beta_vault` data source, part of the public beta Anthropic Terraform provider (`anthropics/anthropic`), retrieves a vault that holds credentials for agents' sessions. The guide below matches common questions to the field of the data source that addresses them.

| Question | Field | Type |
|---|---|---|
| What name do people see for this vault? | `display_name` | String |
| Which vault is this, uniquely? | `id` | String |
| What key-value pairs are attached to it? | `metadata` | Map of String |
| Has it been archived, and when? | `archived_at` | String |
| What are its creation and update timestamps? | `created_at`, `updated_at` | String |

Those six fields make up the full set of read-only attributes on the data source. The contents of `metadata` are arbitrary pairs attached to the vault, and `display_name` is the human-readable label, as distinct from the identifier in `id`. For a vault that has not been archived, `archived_at` comes back null; otherwise it gives the time of archiving. The values of `created_at` and `updated_at` follow RFC 3339 format.

A different question is how to send extra beta values when reading the vault. That is the job of `betas`, the data source's one optional argument, typed as a List of String. Its entries supplement the `anthropic-beta` header rather than replacing what is already there. The header is built from `managed-agents-2026-04-01`, which goes out every time, the `betas` configured on the provider, and whatever the data source's own `betas` lists.